**When a launch changes how data is handled**

Collecting new data, using data for a new purpose, or sharing it in a new way each calls for legal review at launch. The reviewer identifies the data involved, sorts new from existing, tests the purpose against the current privacy policy and looks for any third party seeing it for the first time. Whether fresh notice, consent or an assessment is needed gets decided only after researching the regimes where affected users are. With no data changes (pure UI, or infra adding no logging) the step is skipped. This is the privacy category of Anthropic's product-legal launch review framework, which leaves common findings to the privacy-legal plugin's PIA skill.